**How to start a screen share with audio in the Zoom Video SDK for Web**

These steps follow the screen share guide in the Zoom plugin for Claude, kept in the anthropics/knowledge-work-plugins repository. In the code, `client` is the SDK client and `stream` is the media stream from `client.getMediaStream()`.

**1. Find out whether the user may share.** Share privilege is the host-controlled setting for who can share: `SharePrivilege.Unlocked` lets anyone share, `SharePrivilege.Locked` limits it to the host, and `SharePrivilege.OneParticipant` allows one person at a time. Consult `getSharePrivilege()` and `isShareLocked()` before making any attempt to share.

```javascript
const privilege = stream.getSharePrivilege();
```

**2. Start the share from a user action.** Browsers require user interaction before audio can be shared, so share audio needs a user gesture. Putting the call behind a button ties it to a click. In React:

```typescript
const startShare = async () => {
  const canvas = document.createElement('canvas');
  await stream.startShareScreen(canvas, {
    audio: true,
  });
  setIsSharing(true);
};

<button onClick={startShare}>Share Screen</button>
```

The `audio: true` option shares system or tab audio. `setIsSharing` is a React state setter that tracks whether the local user is sharing.

**3. Prepare for a forced stop.** A share does not always end because the user chose to end it: the host can make the user stop. Listen for `passively-stop-share`, whose payload is a `PassiveStopShareReason` enum value, and reset the interface:

```typescript
const handlePassiveStop = () => {
  setIsSharing(false);
};

client.on('passively-stop-share', handlePassiveStop);
```

When the user ends the share voluntarily, call `stream.stopShareScreen()` and set the state to false.